**Documenting inputs and showing concrete calls**

What type a slash command input takes, which values or ranges are valid, and what its default is should be written out for every argument of a Claude Code command; that detail belongs under the ARGUMENTS heading of the command's embedded HTML comment. Concrete calls for common use cases and edge cases, with their expected outputs, belong under EXAMPLES. One sample pairs `/command-name feature-branch main` with the result "Compares feature-branch with main". The plugin-dev plugin's command-development skill sets out both headings in its documentation-patterns reference.